The browser use tool lets Claude navigate, read and interact with webpages in your own browser environment, while the computer use tool gives it screenshot, mouse and keyboard control of a desktop environment. Connecting either one to a browser or desktop that you supply is the purpose of the browser and computer use SDK toolsets, which are classes in the Python and TypeScript SDKs.